Coders miss claims in two ways: they list conditions that are the wrong ones, or they pick the right condition and code it at the wrong specificity. That observation comes from the icd10-cm-skill in Anthropic's Claude for Healthcare plugin, which accordingly handles a clinical note in two separate stages. Which conditions go on the claim is settled first, and only then is the exact ICD-10-CM code found for each condition.